A procurement officer at a publishing house is asked to get access to Anthropic's most capable model and finds two names, Claude Mythos and Claude Fable. Anthropic's model selection article of July 24, 2026 explained that the Mythos class ships in two packages of the same underlying model. Claude Mythos is for trusted organizations handling dual-use cybersecurity and biology work, and it is only available to organizations under Project Glasswing. Claude Fable is packaged with additional safeguards that make the model safe for use by the general public. Since the publisher is not under Project Glasswing, Fable is the package to request. One condition applies to either choice: Anthropic said both packages require limited data retention so they can be used safely.